To show a company logo in its official brand color on a funding slide, S&P Global's funding-digest skill (anthropics/financial-services) edits the SVG from the `simple-icons` package so its opening tag carries a fill taken from `icon.hex`. The `sharp` library then produces a 128×128 PNG, using `fit: 'contain'` and a background with alpha 0 for transparency:

```javascript
const coloredSvg = icon.svg.replace('<svg', `<svg fill="#${icon.hex}"`);
await sharp(Buffer.from(coloredSvg))
    .resize(128, 128, { fit: 'contain', background: { r: 255, g: 255, b: 255, alpha: 0 } })
    .png()
    .toFile(outputPath);
```

These steps form the body of the function `simpleIconToPng`.